A developer at a market research firm runs an agent that compiles competitor reports overnight. Some jobs wander much further than expected, so she wrote a script that watches spending and kills the job when it looks too expensive. She would rather have the platform hold the limit.

Claude Managed Agents (in beta, header `managed-agents-2026-04-01`) supports this with a session budget. A session is an agent instance running in an environment, and its create request accepts an optional `budget` object. The budget is a hard ceiling on list cost: everything the session consumes is priced at public list rates, and new model requests stop once the running total reaches `max_list_cost`.

This Python SDK call caps a report job at $5, with the amount given in cents:

```python
session = client.beta.sessions.create(
    agent=agent.id,
    environment_id=environment.id,
    budget={
        "type": "limit",
        "max_list_cost": {"amount": "500", "currency": "USD"},
    },
)
```